**Finding out which credential the `ant` CLI used**

The staging data that Noor expected is missing from her terminal. She builds a plant-care reminder app, and her commands with `ant`, the Claude Platform command-line tool, seem to run in some other workspace. She has been opening config files and printing environment variables one by one, trying to guess which setting wins.

One command answers the question:

```bash
ant auth status
```

The rows marked `(active)` are the ones to read. Under `Credentials`, the marker shows the credential source that the CLI selected. Under `Workspace`, it shows the workspace that won. That makes it the tool for diagnosing a workload that picked the wrong credential or workspace.

The command describes the current setup and doesn't perform a health check. Noor should read its output herself and never make a script depend on its exit status.